An IT administrator at a design agency rolls out new Claude Code versions on her own schedule, so she switched off the main auto-updater with `DISABLE_AUTOUPDATER`. The team's plugins are a different matter: they change often, and she wants each machine to pick up new plugin versions without her help.

`FORCE_AUTOUPDATE_PLUGINS` separates the two. Setting it to `1` forces plugin auto-updates even when the main auto-updater is disabled via `DISABLE_AUTOUPDATER`. She leaves her existing `DISABLE_AUTOUPDATER` setting in place and adds one entry under the `env` key of a `settings.json` file:

```json
{
  "env": {
    "FORCE_AUTOUPDATE_PLUGINS": "1"
  }
}
```

Claude Code reads the variable directly from the file, so it takes effect no matter how `claude` was launched.